**Q: Which part of an engineering org usually ends up owning Claude Code tooling and rollout?**

Usually developer experience or developer productivity. Anthropic's May 14, 2026 article "How Claude Code works in large codebases" says the teams that manage Claude Code tooling and adoption tend to sit under one of those two names. That function is typically the one already responsible for onboarding new engineers and building developer tooling. Anthropic describes this as a tendency among the organizations it observed. The same article says an organization with no dedicated team can assign the work to a single responsible person as the minimum viable arrangement.